**Listing a channel's routines in Claude Tag**

Claude Tag lists a channel's routines on request. A routine is standing work that Claude runs on a schedule, such as a weekly status digest. When someone asks for the list, Claude shows each routine together with the day and time it scheduled for that routine. Those times are worth reading closely, because checking them is how a team confirms that the time zone is right.